Running several graded goals in one Claude Managed Agents session means running them one after another, because only a single outcome (a target result checked against a rubric) is supported at once. The cue to proceed is the previous outcome's terminal `span.outcome_evaluation_end` event. After it arrives, the application starts the following goal with a fresh `user.define_outcome` event. Outcomes are in beta and require the `managed-agents-2026-04-01` header.